Regex parsing with `grep` or `sed` breaks on Claude API responses. A JSON string is allowed to contain any character, so quotes, escape sequences and multi-line content defeat pattern matching. In a shell, save the response with `curl -s` and let `jq` extract the fields.

```bash
response=$(curl -s https://api.anthropic.com/v1/messages \
  -H "Content-Type: application/json" \
  -H "x-api-key: $ANTHROPIC_API_KEY" \
  -H "anthropic-version: 2026-10-21" \
  -d '{"model":"claude-opus-5-6","max_tokens":16000,"messages":[{"role":"user","content":"Hello"}]}')

echo "$response" | jq -r '.stop_reason'
```